**Pointing a workflow at version 1.0 of Claude Code Action**

Switching a GitHub workflow step from v0.x to v1.0 of Claude Code Action means editing the version suffix on its `uses:` line. The API key line needs no edit: the migration guide's examples carry `anthropic_api_key: ${{ secrets.ANTHROPIC_API_KEY }}` over unchanged. Where the older examples ended the reference in `@beta`, the migrated ones end it in `@v1`:

```yaml
- uses: anthropics/claude-code-action@v1
```